# Hardening review: four exposure points in SPIRE authentication to the Claude API

Under Workload Identity Federation, a workload trades a JWT-SVID (a signed token from SPIRE) at Anthropic's token-exchange endpoint. This review looks at where keys, sockets and tokens are exposed.

**1. The key-publishing endpoint.** The OIDC Discovery Provider serves the discovery document and the JSON Web Key Set (JWKS) over HTTPS. TLS terminates either in the provider's built-in ACME support or at a load balancer placed in front of it. This configuration uses ACME:

```text oidc-discovery-provider.conf
domains = ["oidc-discovery.prod.example.com"]

server_api {
    address = "unix:///run/spire/sockets/private/api.sock"
}

acme {
    email        = "platform@example.com"
    tos_accepted = true
}
```

**2. The Server API socket.** The `server_api` block works only if the provider can reach that socket, and the socket is privileged. When the provider should not hold Server API access, replace the block with `workload_api`, which takes `socket_path` and `trust_domain` and obtains the bundle through a SPIRE Agent's Workload API. The same substitution serves a provider whose node cannot reach the Server.

**3. The token at rest.** A JWT-SVID is a bearer credential. In Kubernetes, spiffe-helper runs as a sidecar and writes the token into an `emptyDir` volume declared with `medium: Memory`, which keeps it off the node's disk. The volume is mounted at `/var/run/secrets/anthropic.com` in both the sidecar and the application container. The host's SPIRE Agent socket is mounted into the sidecar, and the application container gets `ANTHROPIC_IDENTITY_TOKEN_FILE=/var/run/secrets/anthropic.com/token`.

**4. The token's lifespan.** SPIRE's built-in default is 5 minutes, adjustable with `default_jwt_svid_ttl` on the Server or with an override on a registration entry. Audit both, since either must be no higher than the federation issuer's configured maximum, 1 hour by default.